The study-plan skill in the law-student plugin of Anthropic's claude-for-legal repository handles both a student who lags and a student who is ahead. Falling behind shows up as scheduled sessions not appearing in `session_history`, the log of completed sessions in `study-plan.yaml`. In that case the skill tells Claude either to compress coverage or to note the gap and ask the student. For a student who is ahead, Claude is told to open up time for deeper drilling on weak subjects.